# Return Values Versus Status Notifications in Zoom Cloud Recording

The `RecordingManager` class, from the Windows Video SDK cloud recording example in the Zoom plugin of Anthropic's knowledge-work-plugins repository, learns about a recording in two ways. One is the value that a method call returns. The other is a `RecordingStatus` notification that arrives through a callback.

**Return values.** The `IZoomVideoSDKRecordingHelper` is the SDK object that controls recording. Its methods `canStartRecording()`, `startCloudRecording()`, `stopCloudRecording()`, `pauseCloudRecording()` and `resumeCloudRecording()` each give back a `ZoomVideoSDKErrors` value, and a call succeeded when that value equals `ZoomVideoSDKErrors_Success`. Some calls never reach the SDK: `PauseRecording()` and `ResumeRecording()` return false at once if no helper has been obtained, while `StopRecording()` fetches the helper itself when it is missing.

**Status notifications.** The example handles five values. The table shows what each does to `m_isRecording`, the boolean member that tracks whether a recording is running.

| Status | Effect on `m_isRecording` |
|---|---|
| `RecordingStatus_Start` | set to true |
| `RecordingStatus_Stop` | set to false |
| `RecordingStatus_Pause` | unchanged |
| `RecordingStatus_Connecting` | unchanged |
| `RecordingStatus_DiskFull` | set to false, as recording stopped because the disk is full |

**Where the two differ.** Starting and stopping are treated asymmetrically. A successful `startCloudRecording()` leaves `m_isRecording` alone, and only the `RecordingStatus_Start` notification turns it on. A successful `stopCloudRecording()` clears the flag directly, without waiting for `RecordingStatus_Stop`.